An instructor preparing a workshop wants a long, rule-heavy document that students can question about which paperwork each kind of car claim needs. The sample Acme Insurance manual, `cost_optimization/assets/policy_manual.md` in Anthropic's `claude-cookbooks` repository, fits, because its made-up claim intake section lists additional documentation by claim type.

Third-party liability calls for items such as the claimant's demand letter and a scene diagram. Uninsured/underinsured motorist claims need proof of the at-fault driver's insurance status, and hit-and-run claims need a police report filed within 24 hours. Personal injury protection needs an Application for Benefits within 30 days of loss. Rental needs the agreement and final invoice; glass needs damage and VIN photos.

Standards follow the lists. The assigned adjuster, not intake staff, takes recorded statements. A sworn Proof of Loss is due 60 days from written request. All of these rules are fictional.